**Q: Someone on my team mentioned "Fable." I only knew Opus, Sonnet and Haiku. Is that real, and can we get it through our AWS account?**

Claude Fable is a real model family, and Claude Platform on AWS offers it alongside the three you know. The four families and their versions on the platform are:

- **Claude Fable:** 5.2, 5.1 and 5
- **Claude Opus:** 5.6, 5.5, 5, 4.8, 4.7, 4.6 and 4.5
- **Claude Sonnet:** 5.6, 5.5, 5 and 4.6
- **Claude Haiku:** 5.5 and 4.5

Claude Opus 4.5 is available but deprecated. To call a Fable model, use its ID: `claude-fable-5-2`, `claude-fable-5-1` or `claude-fable-5`. These IDs are identical to the ones on the first-party Claude API.